# How to Return Structured Data from an MCP Tool

These steps apply to a Model Context Protocol (MCP) server that implements specification version 2026-07-28 and answers `tools/call`, the method clients use to invoke a tool. The object being built is a `CallToolResult`.

1. **Set `resultType`.** This string tells the client how to parse the result object, and a server on this protocol version MUST send it. The example below uses `"complete"`. Clients MUST read an absent `resultType` as `"complete"` when the result comes from a server on an earlier protocol version, but that backward-compatibility rule does not excuse a 2026-07-28 server from including the field.

2. **Fill `content`.** This array of `ContentBlock` objects is the unstructured result of the call. It is required, so adding structured data does not remove it.

3. **Add `structuredContent`.** This optional field holds the structured result. It is not limited to objects: an array, string, number, boolean or null is equally allowed. If the tool defines an `outputSchema`, the value has to conform to it.

4. **Add other fields as needed.** `_meta` (a `ResultMetaObject`) and `isError` are optional, and the type accepts additional string keys.

The specification's example for a weather reading supplies the data in both forms, once serialized into a text block and once as a real JSON value:

```json
{
  "resultType": "complete",
  "content": [
    {
      "type": "text",
      "text": "{\"temperature\": 22.5, \"conditions\": \"Partly cloudy\", \"humidity\": 65}"
    }
  ],
  "structuredContent": {
    "temperature": 22.5,
    "conditions": "Partly cloudy",
    "humidity": 65
  }
}
```

The quotes inside `text` are escaped because that field is a string containing JSON, whereas `structuredContent` holds the object directly.